**Q: How does `cma-dispatcher` pick which pod gets a session's work? I assumed it was any pod belonging to the sandbox.**

A: The test is stricter than that. Before it assigns anything, `cma-dispatcher` (anthropics/anthropic-cli, built on Kubernetes Agent Sandbox) waits for the claim's Sandbox to be Ready, which applies on the claim path (`sandbox_claim`), and for the Sandbox's pod to be Running. To count as the Sandbox's pod, it must:

- be named by the Sandbox's `agents.x-k8s.io/pod-name` annotation, or named after the Sandbox;
- be controlled by the Sandbox;
- have been created no earlier than the Sandbox's last resume;
- not be terminating.

Once those conditions hold, the dispatcher records the CMA session's work item keyed by that pod's UID.